A graduate student submits a pull request with a Python file and a Jupyter notebook. The feedback he gets is a wall of prose, and he loses track of what he has fixed and where each remark applies.

Three guidelines in the `review-pr` slash command of the anthropics/claude-cookbooks repository address this. Actionable items use checkboxes so that authors can track progress. Comments are specific, with file:line references where possible. For Jupyter notebooks, the review references code snippets instead of cell numbers.

The command's template shows all three at work:

```
- [ ] `file.py:42` - Description of issue or required change
- [ ] `notebook.ipynb` (in cell with `some_code = ...`) - Description
```

The first line points to line 42 of a file. The second identifies the notebook cell by quoting a piece of the code that it contains.